Enforcing a repository's own coding rules before a commit moves code review to an earlier point in development, an approach known as shift-left. For developers who use Claude Code, the plugin that offers this through a link to the Qodo platform is Qodo Skills. Besides fetching and enforcing those rules ahead of a commit, it lets a developer settle Qodo review issues on a pull request from the terminal itself.